A contractor building a desktop app for a language school has to put video lessons inside the app's own window. Before estimating the job, she wants to know which parts of the toolkit are documented in the Claude plugin her team uses.

The partner-built Zoom plugin in Anthropic's knowledge-work-plugins GitHub repository answers this in its Meeting SDK skill. The skill's Electron API Reference file, `electron-reference.md`, says its reference set includes module docs for five areas:

- auth and SDK bootstrap
- meeting service and feature controllers
- settings controllers
- raw data and advanced modules
- generated JS wrapper documentation

She can hold her task list against those five headings. Questions about authenticating and starting the SDK match the first area, and questions about app settings match the third. The file sits at `partner-built/zoom-plugin/skills/meeting-sdk/electron/references/electron-reference.md`.